"On by default" and "always on" describe how two Claude products treat thinking between tool calls. The first phrase applies to the Messages API and the second to Managed Agents, which sets adaptive thinking on its own. In both products, on a model such as Claude Sonnet 5.5, the behavior arrives as part of adaptive thinking and is called interleaved thinking. Only the deprecated extended thinking plus a beta enables it on Claude Opus 4.5 and Claude Haiku 4.5.